**Q: We sell shirts in several sizes and colors. How does the commerce-agents `shopping_agent` package represent a product like that, and what other data types does it define?**

The definitions are in `types.py` of the `shopping_agent` package in Anthropic's anthropics/commerce-agents repository. A product of that kind is a family record with `options` and `variants`. The variants carry `option_values` and `variant_of`. For help mapping a catalog with options and variants onto `Product`, see `docs/backends.md` in the repository.

Beyond products, `types.py` defines the cart, orders, policies and disclosures, along with two session types, `ShoppingSessionContext` and `ShoppingSessionState`. These types are part of what the shopping agent's three runtime paths share: the Messages API, the Claude Agent SDK and Managed Agents.